**Our Claude Code self-hosted test runners live in a persistent Kubernetes fleet, and the CI job can't see their disks. I thought the end-to-end test needed everything on one host. Are we stuck?**

You can still run it. The same-host setup is what the basic recipe assumes: a capture Stop hook on the runner appends each turn's final reply to a file in `E2E_REPLY_DIR`, and the script reads it there. When runners are on separate infrastructure with no filesystem shared with CI, change how the hook delivers the reply. Swap its file write for a POST to an endpoint that your test driver, the script or job running the test, listens on. You give the runner that endpoint's address in `E2E_REPLY_URL`. Self-hosted environments are in public beta on Team and Enterprise plans.